**Reasons a Zoom video subscription can stay silent**

A user ID of 0, or one absent from the participant list, is a possible cause when raw video never arrives in the Zoom Windows Meeting SDK. So is a participant whose video is off, or a subscription to a data type other than `RAW_DATA_TYPE_VIDEO`. The renderer delegate, which receives the frames, may have a faulty `onRawDataFrameReceived()`. The capturing user may also lack permission, being neither host nor co-host and holding no granted permission. Each of these is an item to rule out in the Zoom plugin's "No Frames Received" checklist.